# Service Accounts as Workspace Members in the Claude API

The Claude API's beta organization API includes a group of endpoints named Service Accounts. They manage service accounts in their role as members of a workspace. The group has five operations: List Service Account Workspace Members, then Create, Get, Update and Delete Service Account Workspace Member. Each one sits under the same path, in which `{workspace_id}` is a placeholder for the workspace concerned:

```
/v1/organizations/workspaces/{workspace_id}/service_accounts
```

A single authentication rule covers the whole group. A request must carry an OAuth access token, and that token must have the scope `org:admin`. The rule makes no distinction between operations that read membership, such as List and Get, and operations that change it, such as Create, Update and Delete. Admin API keys are not accepted by any of the five.

Two routes lead to a suitable token. The first is a login command that names the scope explicitly:

```
ant auth login --scope org:admin
```

The second is a workload identity federation rule. Workload identity federation is abbreviated WIF, and Anthropic's reference points readers to the guide "Manage WIF with the Admin API" from each of the five endpoints. Although that guide has the Admin API in its title, an Admin API key still cannot stand in for the OAuth token on the Service Account Workspace Member endpoints.